The worker-classification skill in Anthropic's employment-legal plugin has a conditional rule about company policy. If the plugin's config file, `~/.claude/plugins/config/claude-for-legal/employment-legal/CLAUDE.md`, records the company's house classification policy, Claude is told to apply that policy first. It must then flag any tension between the house policy and the legal test it researched for the jurisdiction and purpose. The rule sits in Step 2 of the workflow, where the applicable tests are identified.